**Decision guide for admins: which control applies in Claude Code 2.1.339**

Claude Code 2.1.339 (December 7, 2026) changed several defaults that administrators manage. Find the outcome you want and use the matching control.

**You want Remote Control on at startup.** The release made Remote Control ask in the terminal before it turns on by default. Admins can still turn it on with `remoteControlAtStartup`, delivered through MDM (device management) or placed in `managed-settings.json`.

**Remote Control is off and you want it back.** The way `disableRemoteControl` is read also changed. Look through the settings files for this entry and remove it:

```
disableRemoteControl: true
```

**You want auto mode kept from reading outside the working directories.** Auto mode's one-time question before its first such read was removed, so it no longer serves as a checkpoint. Use `permissions.blockReadsOutsideWorkingDirectories`, which still blocks those reads.

**You run HTTP hooks with the Bash sandbox on.** How those hooks are sent changed in two setups: behind a company proxy, and on a self-hosted runner that uses `--proxy-authorization-*`. In both, put the host of every hook in `sandbox.network.allowedDomains`.

**You are deciding which Macs can run computer use.** Only those on macOS 14 or later qualify from this version on. On a qualifying Mac, computer use refuses apps that appear on the denied apps list of the Claude desktop app, so consult that list when someone reports that one app cannot be used.